A monday.com agent is given a name and an avatar, along with access permissions and restrictions, and colleagues assign it work through triggers and mentions in the monday platform. The design was intentional. According to an August 2026 claude.com article, monday noticed across its customer base that many enterprises want to put AI to work but often stall at an AI chat running parallel to where they actually do the work.